**Q: I've prosecuted software patents for years, and close eligibility questions split good lawyers. I take it the invention-intake skill hands those off instead of calling them?**

It does. The invention-intake skill in the ip-legal plugin of Anthropic's claude-for-legal repository tells Claude to defer on § 101 calls, the US subject-matter eligibility question. Anything borderline under Alice/Mayo is flagged for specialist review, and it receives a 🟡 verdict with the note "§ 101 — route to specialist for Alice/Mayo analysis." The skill's stated reason matches your experience: § 101 is where practitioners routinely disagree and "where a non-specialist's confident call ages badly."